**Q: Two headaches with our Zoom Video SDK Mac app. Sometimes the media state just hangs, and ever since we updated, things behave inconsistently. Where would you look for each?**

Both symptoms appear in the decision tree of the Video SDK macOS 5-Minute Preflight Runbook, a checklist in the partner-built Zoom plugin for Claude. For stuck media state, it points to a listener binding or order issue, or to a permission or device problem. The runbook's lifecycle order registers event listeners during SDK initialization, before the token fetch and the join, so compare your code with that sequence.

For inconsistent behavior after an update, the runbook points to a version mismatch between the wrapper and the native SDK. It also advises re-checking SDK version compatibility before deployment updates.